**I need Claude Sonnet 4.6 on Amazon Bedrock with app-triggered summaries. Possible?**

Yes, on Amazon Bedrock (bedrock-runtime). On-demand compaction, where you send the `compaction` parameter and get a summary block back, is in beta there and available through the InvokeModel API. The beta, `compact-2026-09-04`, goes in the request body.

Models supported on bedrock-runtime:

- Claude Sonnet 5.6, 5.5, 5 and 4.6
- Claude Opus 5.6, 5.5, 5, 4.8, 4.7 and 4.6
- Claude Haiku 5.5
- Claude Fable 5.2, 5.1 and 5
- Claude Mythos 5.2 and 5.1

Amazon Bedrock's other Messages API listing is shorter and doesn't include Claude Sonnet 4.6.